Activation numbers for Arjun's fitness app had drifted for three months, and he could not tell from the raw charts whether the team was on target or what to do about it.

He can run `/metrics-review`, a command in Anthropic's Product Management plugin. It analyzes product metrics, identifies trends, compares them against targets, and surfaces actionable insights, which matches his questions about the drift, the gap to goal and next steps. For the wider matter of how his team measures itself, the plugin's `metrics-tracking` skill covers the product metrics hierarchy, goal setting with OKRs, dashboard design and review cadences. The plugin's included MCP connections list Amplitude and Pendo for product analytics, supplying usage data, metrics and behavioral analysis. If Arjun connects no tools, he provides the context manually.